The Claude marketplace listing for the Nimbus Land plugin carries a warning: "Only use plugins from developers you trust." The reason it gives is that Anthropic does not control which tools developers make available. Anthropic also cannot verify that those tools will work as intended or that they won't change.